# FAQ: which Claude models can an AWS account call on `bedrock-mantle`?

Claude in Amazon Bedrock serves the Messages API from the `bedrock-mantle` endpoint, which runs on AWS-managed infrastructure. Amazon Bedrock decides access model by model, which leads to the questions below.

**Which models are open to every Amazon Bedrock customer?**
Six are: Claude Fable 5.1 (`anthropic.claude-fable-5-1`), Claude Fable 5 (`anthropic.claude-fable-5`), Claude Opus 4.8 (`anthropic.claude-opus-4-8`), Claude Opus 4.7 (`anthropic.claude-opus-4-7`), Claude Sonnet 5 (`anthropic.claude-sonnet-5`) and Claude Haiku 4.5 (`anthropic.claude-haiku-4-5`).

**Is Claude Opus 5.5 among them?**
No. The endpoint supports Claude Opus 5.5 (`anthropic.claude-opus-5-5`), but it is not listed as open. The same goes for Claude Opus 5 (`anthropic.claude-opus-5`), Claude Sonnet 5.5 (`anthropic.claude-sonnet-5-5`) and Claude Haiku 5.5 (`anthropic.claude-haiku-5-5`). For these four, look up the criteria under Amazon Bedrock model access in the AWS console.

**What about the Mythos models?**
Claude Mythos 5.1 (`anthropic.claude-mythos-5-1`) and Claude Mythos 5 (`anthropic.claude-mythos-5`) are served on `bedrock-mantle` with limited availability. Their access status is "Active (verification required)", so verification has to come before use.

**Claude Fable 5.1 is open here. Can I call Claude Fable 5.2 the same way?**
Not on this endpoint. Amazon Bedrock offers Claude Fable 5.2 and Claude Mythos 5.2 solely on `bedrock-runtime`, its other endpoint, which carries the `InvokeModel` and `Converse` APIs.

**My model isn't named anywhere above. Is it missing from Bedrock?**
It may still be there. The `bedrock-mantle` lineup does not include every Claude model on Amazon Bedrock, so check the models on `bedrock-runtime` next. The AWS documentation page "Endpoint availability by models" shows which endpoint serves each one.